**`CLAUDE_CODE_ENABLE_AUTO_MODE` in Claude Code**

`CLAUDE_CODE_ENABLE_AUTO_MODE` is the Claude Code environment variable that served as the opt-in for auto mode on Bedrock, Vertex, and Foundry. Claude Code 2.1.158, released May 30, 2026, made auto mode available on those three platforms for Opus 4.7 and Opus 4.8. Auto mode is the mode in which a classifier evaluates Claude's actions. Users on these platforms opted in by setting the variable to `1`:

```bash
export CLAUDE_CODE_ENABLE_AUTO_MODE=1
```